Changing the request format of your model gateway also means rewriting its address on a self-hosted Claude Managed Agents server. A `bedrock-invoke` route is `https://`, carries `{model}` where the model ID belongs, and finishes with `/invoke`, as in `"https://llm-gateway.example.com/v1/model/{model}/invoke"`. A `vertex-raw-predict` route must close with `/{model}:rawPredict`. An `anthropic-messages` route has no placeholder and is written out in full, like `"https://llm-gateway.example.com/v1/messages"`. All three shapes go in one setting, `inference.gateway.url`.